Mei wanted Claude Code to stop quitting on her team's native Windows laptops, so she relaxed one line of the company policy. It launches now, but one analyst reports that Claude won't run shell commands anymore.

The policy requires Bash sandboxing, which confines Claude's shell commands and on Windows runs only in WSL2. Her edited version reads:

```json
{
  "sandbox": {
    "enabled": true,
    "failIfUnavailable": false,
    "allowUnsandboxedCommands": false
  }
}
```

When `failIfUnavailable` is `false` or removed, Claude Code starts on native Windows but can't sandbox commands. Bash tool commands run unsandboxed. With `sandbox.allowUnsandboxedCommands` also `false`, PowerShell tool commands don't run, apart from some excluded commands. On most computers without Git for Windows, PowerShell is Claude's only shell, which fits the analyst's report.

Moving these users to Claude Code in WSL2, with `bubblewrap` and `socat` installed, gives them working sandboxing.